**Q: Searched RubyGems and Packagist for a Google Cloud edition of the Anthropic SDK. What am I supposed to install for Claude Models on Google Cloud (Anthropic managed)?**

In Ruby and PHP, you install the Anthropic SDK together with a Google authentication package. For Ruby, that's two gems, and the client class is `Anthropic::GoogleCloudClient`:

```bash
gem install anthropic googleauth
```

For PHP, it's two Composer packages, and the client class is `Anthropic\GoogleCloud\Client`:

```bash
composer require anthropic-ai/sdk google/auth
```

The Google package is spelled `googleauth` in Ruby and `google/auth` in PHP. Either client resolves your Google credentials and builds the base URL from your project, location, and workspace ID. The SDK client for Claude Models on Google Cloud (Anthropic managed) is in beta in both languages.